Someone who hosts with Hostinger and works in Claude Code may want to handle hosting tasks from the same place they write code: shipping a site, changing DNS, running WordPress or operating a VPS server. The Claude plugin marketplace has an entry for this, called the Hostinger Connector. Besides Websites, Domains & DNS, WordPress and VPS, it reaches Ecommerce, Email, Email Marketing and Subscriptions & Payments, for deploying, managing and monitoring Hostinger services.